A landscaper finishes a site visit and thumbs four lines into her phone before driving to the next job: the customer's name, a rough description of the yard work, and little else. She wonders whether that is too thin to hand to Claude for a proposal, or whether she should sit down tonight and write it herself.

The proposal-builder skill in Anthropic's Small Business plugin, kept in the GitHub repository anthropics/knowledge-work-plugins, answers this in its discovery extraction reference. Discovery is the information an owner gathers about a job before pricing it. The reference treats scrappy notes, including four lines typed on a phone, as enough to start, and it says that starting from them is better than the owner writing the proposal from scratch. She can paste the four lines as they are, and the skill has Claude extract what is there and ask about the rest.